**Q: Zoom Video SDK, Windows. Where does the root object come from, and how deep does the object tree go?**

The root comes from a global factory function, `CreateZoomVideoSDKObj()`, which returns an `IZoomVideoSDK*`. The Windows navigation guide in the Zoom plugin for Claude (a partner-built plugin in `anthropics/knowledge-work-plugins`) labels that function Level 0 and describes the full hierarchy as 5 levels deep. Everything else hangs off the pointer it returns: helpers and lifecycle methods sit at Level 1, user objects (`IZoomVideoSDKUser`) at Level 3, the canvas and raw data pipe at Level 4, and your own raw-frame callback, `IZoomVideoSDKRawDataPipeDelegate`, at Level 5.